Sofia, an engineer at a property management startup, has her search object collecting result lists from several indexes, but the method ends in a placeholder comment where the lists should be combined.

In the Python `Retriever` class of the multi-index RAG pipeline from the Claude Academy course on Claude with Google Cloud's Vertex AI, that gap inside `search(self, query_text, k=1, k_rrf=60)` holds the merge logic. It does four things:

1. It tracks document ranks across all search results in `doc_ranks`.
2. It calculates Reciprocal Rank Fusion (RRF) scores with `calc_rrf_score`. RRF sums `1 / (k + rank_i(d))` over the result lists, with a constant that is typically 60.
3. It keeps the documents scoring above 0.
4. It returns the top-k documents sorted by their combined score.

Sofia writes those steps after the line that gathers `all_results`.